# Choosing a Permission Mode in Claude Code

Claude Code protects your work with two mechanisms. Checkpoints let you undo file changes, and permissions determine what Claude may do without asking you. A permission mode is the overall setting for the second mechanism. Pick one by deciding how and when you want to be consulted.

| If you want | Choose | What happens |
| - | - | - |
| Risky actions stopped without prompts | Auto | A classifier reviews most actions in the background and blocks the risky ones rather than asking you |
| A say on edits and commands | Manual | Claude asks before file edits and shell commands |
| Free editing, with a check on other commands | Accept edits | Claude edits files and runs common filesystem commands such as `mkdir` without asking |
| An approach to review first | Plan | Claude explores and proposes a plan before it starts the work |

Two conditions affect the choice.

**Accept edits depends on where the session runs.** Outside a cloud session, this mode still asks you about other commands that aren't read-only. That qualification matters, since the promise to keep asking is stated only for sessions that are not cloud sessions.

**The starting mode depends on your version and plan.** From Claude Code v2.1.283 onward, Auto is the built-in starting permission mode for interactive terminal and VS Code sessions. On versions before v2.1.283, Auto is the built-in starting mode only on the Pro, Max, Ultra and Team plans.

Note also that Auto's classifier reviews most actions, which is not the same as all of them. If you want to be asked before file edits and shell commands, Manual is the mode that does so.